**Catching a lost trail map before the guidebook goes to layout**

A hiking-guide publisher has an agent on a self-hosted Claude Managed Agents server produce one map per trail. The pipeline waits for `session.files_synced`, the preview event sent when a turn's outputs finish copying, then downloads whatever is listed. Layout staff are the first to notice a gap.

The pipeline is missing a step between waiting and downloading. `session.error` events report any outputs that the server couldn't store, so the client should list the session's events of that type. The request carries the same two betas as the wait. In the Python SDK:

```python
betas = ["managed-agents-2026-04-01", "self-hosted-files-2026-12-09"]
events = client.beta.sessions.events.list(
    session_id, types=["session.error"], betas=betas
)
```

If `events.data` holds errors, the pipeline can flag the guidebook before handing it on. Deleting the session deletes its outputs, so the download comes before any cleanup.